Two tabs are open in an automated browser at a travel agency, one showing flights and one showing hotels. The integration engineer needs to know where a script's code is carried in a tool call and how the call says which tab should run it.

The answer is in `BetaBrowserJavaScriptExecInput`, the input of the `javascript_exec` action in the browser toolset of the Claude API's beta Messages reference. Its `text` field is a string holding the JavaScript to execute in the page context. Its `tab_id` field names the tab to act on; it is optional, may be a string or null, and defaults to the active tab when omitted.

If the hotel tab is not the active one, the input has to name it. The tab identifier and the page variable below are illustrative, and the code is an expression without `return`:

```json
{
  "text": "window.nightlyRate",
  "tab_id": "hotels_tab"
}
```